**Q: Our marketing team already uses AthenaHQ to track how our brand shows up in AI answers. Am I right that we can work with it from inside Claude?**

Yes. The Claude marketplace lists an AthenaHQ plugin that lets authorized users analyze their brand's AI visibility and manage their AthenaHQ workspace from Claude. According to the listing, it brings metrics, sources, competitor benchmarks and content workflows into Claude. AthenaHQ is a Generative Engine Optimization (GEO) and Answer Engine Optimization (AEO) platform, so the visibility in question is how a brand appears across AI answer engines. What you can reach is limited to the organization and websites available to the AthenaHQ account you authenticate with.